Before you try to link an AWS account, Google Cloud project, or Azure subscription to an Anthropic organization, check your permissions in your own organization and in each one that the Verification Portal has linked to it. All of them must give you a role that can link accounts. The qualifying roles are Owner or Primary Owner for Claude Team and Claude Enterprise plans, and Admin for the Claude Console.